# Questions and answers: when Claude Code's auto mode isn't doing what you expected

Auto mode is the permission mode in which a classifier model, not the user, reviews Claude's actions. Manual mode asks the user before most edits, shell commands, and network access.

**I use Sonnet 4.6 on Google Cloud's Agent Platform. Why did my terminal session open in Manual mode?**
Check the Claude Code version. Agent Platform, Amazon Bedrock, Microsoft Foundry, and signed-in Claude apps gateway sessions offer auto mode by default for Claude Opus 4.6 or later, Sonnet 4.6 or later, Haiku 5.5, and the Fable models. There, Sonnet 4.6 and Opus 4.6 need v2.1.328 or later, and Haiku 5.5 needs v2.1.293 or later. On anything older, update Claude Code.

**I passed `--permission-mode auto` and still got Manual. `Shift+Tab` never shows `auto` either.**
Both are effects of `disableAutoMode` being set to `"disable"` in managed settings, which is how an administrator keeps developers from using auto mode.

**What does `auto mode disabled by settings` mean in the middle of a task?**
The `disableAutoMode` setting has just reached your session from an admin-deployed source, so the session left auto mode. Versions before v2.1.251 behaved differently, and a running session stayed in auto mode until it ended.

**Auto mode is on, but a call was refused with `a hook changed this call's input after auto mode reviewed it`. Why?**
Claude Code can have the server review actions in auto mode. When a hook or mod modifies an action's input after that review, Claude Code can deny the action with no verdict. Interactive terminal and VS Code sessions on a direct Anthropic API connection include this text in the denial.